**Does an admin script need curl or can it use an SDK?**

The answer depended on the resource as of August 26, 2026. Curl was still the only route to usage and cost reports and to Claude Enterprise analytics and user management. Work on workspaces and their members, organization members and info, invites, service accounts, API keys, rate limits, customer-managed encryption keys, or workload identity federation issuers and rules could move to the `ant` CLI or an SDK in Ruby, PHP, Java, Go, C#, TypeScript, or Python. Those Admin API operations were placed under `client.beta.organization`.